**Architecture decision record: keep-alive requests for a short-pause review assistant**

**Context.** The assistant runs on Claude Fable 5.1 through the Claude API and waits a few minutes for a reviewer on many turns. The options are the 1-hour prompt cache or the 5-minute cache kept warm with keep-alive requests, which resend the unchanged prompt prefix with `max_tokens: 0`.

**Decision.** Use keep-alive requests, and resend any that are refused.

**Evidence.** In Anthropic's 20-issue triage tests, keep-alive beat the 1-hour cache on Claude Fable 5.1 and Claude Fable 5.2 with no pauses, with 10% of turns paused, and with a 6-minute pause on every turn. On Claude Fable 5.1 a cache read costs 0.025x the input price and writes keep the standard multipliers, which makes re-reading cheaper than paying the 1-hour write premium. In the August 26, 2026 runs, each answered `max_tokens: 0` request refreshed the cache and reported no output tokens. The August 23 runs had sent `max_tokens: 1`.

**Consequences.** The sender must handle lost requests.

- *Refusals.* In the Claude Fable 5.1 test with 45-minute pauses, three send-once sessions lost requests to rate-limit refusals and were dropped from the mean. The reported $0.71 USD per 5-issue session came from six sessions that resent refused requests within two seconds.
- *Timeouts.* The Claude Fable 5.2 test client waited 30 seconds, never retried, and abandoned 3 of 886 requests, all under 45-minute pauses. Including the two sessions affected lifts the keep-alive mean from $0.65 USD to $0.73 USD, which is $0.20 USD above the 1-hour cache.

**Revisit when.** Pauses grow long. At 45 minutes the 1-hour cache was cheaper on both models, and on Claude Fable 5.1 the accumulated keep-alive requests exceeded the write premium.